**Required top-level fields in a Claude Code `marketplace.json`**

`name`, `owner`, and `plugins` are the three top-level keys that every Claude Code plugin marketplace file, `marketplace.json`, must have. `name` is a string that identifies the marketplace. `owner` is an object with maintainer information: its own `name` is required, while `email` and `url` are optional. `plugins` is an array of plugin entries. Claude Code validates each entry separately, so a single invalid entry doesn't fail the marketplace.

This fragment shows the first two keys:

```json
"name": "my-marketplace",
"owner": { "name": "Acme", "email": "tools@example.com" }
```